Lena, a Mac administrator at a research institute, has built a third-party inference configuration in Claude Desktop, tested it with **Apply Changes**, and clicked **Export** to get a `.mobileconfig` file. She wants it to cover each Mac as a whole, whoever logs in, and she is about to drag it into her MDM (device management) console.

One check comes before the upload. She opens the exported file and looks at `PayloadScope`, which should be `System`:

```xml
<key>PayloadScope</key>
<string>System</string>
```

If the file has a different value, she changes it to `System` and then uploads it. The check is part of deploying Claude Desktop as a machine profile, the kind that the MDM installs for the whole computer. Each Mac should get one such profile with the complete configuration in it.